An analyst at a venture fund is charting how quickly AI app-building companies grow their revenue, and she needs dated data points for one that builds on Claude.

Anthropic's customer case study on Lovable supplies three. Lovable, whose product turns a plain-language description of an app into software, launched in November 2024. Twelve months after launch, it reached $200 million in annualized recurring revenue (ARR). When the case study was written, the company was at $400 million ARR.

For her chart, the first two points are tied together: the launch month, and the $200 million mark a year later. The $400 million figure describes Lovable at the time of the case study, so she should label it that way and attribute all three figures to Anthropic's case study.